Claude Desktop is where a developer can try an example MCP App, the interactive UI that an MCP server renders in a conversation. The setup has four steps:

1. Install Claude Desktop and sign in.
2. Go to **Settings > Developer** and click **Edit Config**.
3. Add an example server to `claude_desktop_config.json`.
4. Save the file and restart the desktop app, which connects the server.